**Q: I've heard Replit has support ready on the very day Anthropic releases a new model. True, and if so, how do they manage it?**

A: It's true according to Anthropic, whose Problem Solvers page says that "when a new model ships, Replit ships the same day." The arrangement behind it is early access: Anthropic brings Replit in on early research previews, and Replit builds against what is coming. The relationship began in early 2024, when Replit, which lets people build software in natural language without coding experience, chose Claude for its coding capabilities. That decision later evolved into a partnership between the two companies.